How a product manager can use her own agent product to get unblocked and win back time for craft is the subject of a first-person account by Jess Yan. Yan is the product manager for Claude Managed Agents, and the product she relies on in that account is Managed Agents itself. Her piece appeared on claude.com under the title "Product development in the agentic era."